Whether a preliminary patent search happens during an ip-legal freedom-to-operate triage depends on having a connector such as Solve Intelligence Patents or some other patent-research MCP (Model Context Protocol) connector. If none is present, the output must say so, and the analysis works from the patents the user provided. The search step comes after an intake on product or process, technical detail, jurisdictions, known patents and timing. Both steps are defined in the fto-triage skill of Anthropic's claude-for-legal repository.